**Q: My team assumes that anything bought through AWS gets new Claude models late and follows a separate AWS retirement calendar. Is that true of Claude Platform on AWS? And do we lose any context length?**

Those assumptions don't fit Claude Platform on AWS, which Anthropic runs itself while AWS supplies authentication, access control and billing. A new model typically shows up there on the day that it launches on the first-party Claude API. Note the word "typically": same-day is the norm, and exceptions are possible. Deprecation and retirement follow the first-party Claude API's lifecycle schedule, so those are the dates to plan around. Context windows match as well: each model has the same context-window size on Claude Platform on AWS as it has on the first-party API.